**Organization settings > Tunnels: who can see it**

**Tunnels**, under **Organization settings** in claude.ai, is where an Owner manages MCP tunnels. If the page is absent, or its link opens a different settings page, check two things. You need to be an Owner in an organization on the Enterprise plan, and no compliance configuration may rule out tunnels. With both conditions met, ask your Anthropic account team for access to MCP tunnels. A version of the page that offers only archiving and revoking is expected once the organization has lost the use of tunnels.